Monthly API credits for Claude Max, Ultra, and Team plans are separate from the plan's limits. They are Claude Platform credits for building apps and agents with the Claude API, and they don't change the usage limits that a subscriber has in Claude, Claude Code, or Claude Cowork.